**Messages API coverage under Anthropic's BAA**

The Messages API on Claude Platform is covered as an Eligible Service under Anthropic's Business Associate Agreement (BAA). Six of its features share that coverage: prompt caching, structured outputs, memory, web search, the bash tool and the text editor tool. Their coverage applies under versions of the BAA accepted after 4/1/26. The list is closed, so any Messages API feature that does not appear among these six is not covered under the BAA.